`permission_mode.accept_all_edits` and `permission_mode.dangerously_always_allow` are two action slugs in the Claude Office add-in's `access_policies` setting. The first gates the "Accept all edits" and "Skip all permissions" modes. Users in either mode go back to "Ask before edits", and connector (MCP) "Always allow" choices are unaffected. The second gates the "Dangerously always allow" button and the "Skip all permissions" mode that the button switches to. Users in that mode move to "Accept all edits", or to "Ask before edits" when `permission_mode.accept_all_edits` is denied as well.